**Troubleshooting: checking an Idira SWA workload's credential wiring (Python SDK)**

*Symptom:* a workload that uses Idira Secure Workload Access (SWA) and Workload Identity Federation isn't confirmed to be exchanging its JWT-SVID, the short-lived JWT with its SPIFFE ID, for an Anthropic access token. The checks depend on how the SDK obtains the JWT-SVID.

**If spiffe-helper writes a token file.** Look for all five variables in the workload's environment: `ANTHROPIC_FEDERATION_RULE_ID`, `ANTHROPIC_ORGANIZATION_ID`, `ANTHROPIC_SERVICE_ACCOUNT_ID`, `ANTHROPIC_WORKSPACE_ID` and `ANTHROPIC_IDENTITY_TOKEN_FILE`. The last one should be `/run/swa-agent/anthropic/token`. The service account ID is that of the Anthropic service account, which is distinct from the pod's Kubernetes service account. With these set, an argument-free client is enough for a test:

```python
import anthropic

client = anthropic.Anthropic()
message = client.messages.create(
    model="claude-opus-5-6",
    max_tokens=1024,
    messages=[{"role": "user", "content": "Hello, Claude"}],
)
```

A reply is half of the evidence. Open the Workload identity page in the Claude Console and find a successful exchange under **Authentication events**. A reply with no exchange means that the SDK used another credential, so unset `ANTHROPIC_API_KEY` and `ANTHROPIC_AUTH_TOKEN` and retry.

**If a token provider function fetches the JWT-SVID.** Verify that the socket address fits the platform:

| Platform | `SPIFFE_ENDPOINT_SOCKET` |
| --- | --- |
| Kubernetes | `unix:///tmp/swa-agent/public/api.sock` |
| VMs and bare metal | `unix:///run/swa-agent/api.sock` |

On Kubernetes, the application container also needs `/tmp/swa-agent/public` mounted at that same path from a `hostPath` volume.